Developers running a `self_hosted` environment in the Claude Managed Agents beta have prebuilt workers available to drive it. In sessions on such an environment, the integration must supply `agent_toolset` results through `user.tool_result` events, a job that the SDK helpers and the CLI handle automatically. The workers come with SDK helper options, filesystem paths, environment variables and command-line flags, and those flags belong to `ant beta:worker`.